**Some of our laptops were on the admin console for a while before we pushed a managed profile. Their sign-ins expired long ago, so I assume they'll stay on the profile after the next Claude Desktop update?**

An expired sign-in doesn't protect them. If the user hasn't signed out of the app since using the Enterprise Admin Console, the device returns to the console's configuration at its first launch on Claude Desktop 2.37337.0 or later. It needs no fresh sign-in and shows the user no prompt.

To stop this, add `disableDeploymentModeChooser` to the profile before the devices update. Don't count on `forceLoginOrgUUID` alone: it blocks the move only for organizations that the key leaves out.